**I've heard the pitch-deck skill gives up on fixing slides after a set number of tries. Is there really a cap?**

There is, and it is three cycles. The pitch-deck skill in Anthropic's anthropics/financial-services repository tells Claude not to keep validating and fixing indefinitely, because some issues, such as font rendering and complex shape alignment, may require manual intervention in PowerPoint. Cycles one and two fix issues and re-validate, and cycle three documents whatever persists and escalates to the user. If issues remain after three cycles, Claude lists each one with its slide number and description, explains what was attempted, and delivers the file with this disclaimer: "The following issues could not be resolved automatically: [list]. Manual review required."